**We pass telemetry headers into `headers_wo` from an input variable. Could that value leak through a saved plan file?**

It can, unless the variable is ephemeral. A saved Terraform plan records the value of every variable that isn't declared ephemeral, whichever argument the variable feeds.

In the Anthropic Terraform provider, write-only arguments have names that end in `_wo`, like `headers_wo` on `anthropic_beta_telemetry_destination`. Declare each variable that supplies one of them with `ephemeral = true`:

```hcl
variable "telemetry_headers" {
  ephemeral = true
}
```

Do the same for the variables behind the write-only arguments of vault credentials and of a deployment's GitHub repository. Keep treating saved plans as secrets afterward.